# Blocking versus async: two ways to answer a slow tool on the Claude API

Consider a custom tool, `transcode_video`, that needs 5 minutes. In an ordinary tool loop, the application sends no `tool_result` until the video is done, so the agent is silent every time Claude calls the tool. Async tools are meant for custom tools that take minutes. The application answers the call right away and sends the real output once it is ready, in what is called a late result. Some features are limited or unavailable with async tools.

| | Blocking | Async |
| --- | --- | --- |
| First `tool_result` | The finished output | A running result, sent at once |
| Output | In that first result | In a late result |
| Calls from Claude in the meantime | None | Possible |

A running result is a `tool_result` with `"status": "running"`, and sending one first is what makes the call async:

```json
{
  "type": "tool_result",
  "tool_use_id": "toolu_01",
  "content": "Started job 31. The video is still transcoding.",
  "status": "running"
}
```

The tool's definition carries no async marker. The application picks the blocking or async answer separately for each call, and only a call to a custom tool is eligible.

The last table row brings two consequences. Claude needs a way to pause, which the wait tool (`wait_20261101`) supplies. Lacking it, Claude could only keep checking on the work or end its turn with nothing to say. Claude can also reach for a risky tool, such as a deploy or a payment, before an approval or check has passed, so the application's own code must enforce those gates.

Async tools require a model that supports them and a tool loop of your own. Requests sent through the SDK or the CLI need the latest version.